**`CLAUDE_ENABLE_STREAM_WATCHDOG`**

`CLAUDE_ENABLE_STREAM_WATCHDOG`, together with `CLAUDE_STREAM_IDLE_TIMEOUT_MS`, controls Claude Code's stream watchdog in the TypeScript Agent SDK. The watchdog aborts an API request when the response headers have arrived but the body stops streaming. It is enabled by default for all providers. Setting `CLAUDE_ENABLE_STREAM_WATCHDOG=0` turns it off:

```typescript
import { query } from "@anthropic-ai/claude-agent-sdk";

const result = query({
  prompt: "Analyze this code",
  options: { env: { ...process.env, CLAUDE_ENABLE_STREAM_WATCHDOG: "0" } },
});
```